# Worked example: three HTTP MCP servers in one `claude -p` run

A developer starts Claude Code in non-interactive mode with `claude -p`. Three HTTP MCP servers are configured, named `metrics`, `tickets`, and `docs`, and each one fails in its own way.

**`metrics` answers its first connection with a 5xx response.** That is a transient error, like a timeout or a refused connection, so Claude Code retries up to three times. Had all the retries failed, it would have marked `metrics` as failed. These retries cover HTTP and SSE servers; a stdio or WebSocket server gets none on its first connection. Here the second try works.

**`docs` returns an authentication error at first connection.** Ordinarily Claude Code stops there, because authentication and not-found errors call for a configuration change. This server, however, gets its `Authorization` header solely from a `headersHelper`. Claude Code re-runs that helper on each attempt and may receive a fresh credential, so it retries, and `docs` connects.

**`tickets` connects, then drops partway through the run.** Claude Code attempts to reconnect up to five times, and all five attempts fail. Claude finishes the work without the `tickets` tools. If the last failure had been transient, Claude Code could have kept retrying this HTTP server for up to about a day, but the server in fact needs a new sign-in.

The developer confirms that `claude mcp list` shows the server and logs in before retrying:

```bash
claude mcp list
claude mcp login tickets
```

Starting the `claude -p` run again then retries the connection. In an Agent SDK session, the developer would reconnect the server from code instead.